**Q: I've worked with the Anthropic Terraform provider for a while. My recollection is that `web_fetch` in the `anthropic_beta_agents` data source carries more than the on/off flag and permission block, including domain lists and a token number. Correct?**

Correct. In the Anthropic Terraform provider (`anthropics/anthropic`, public beta), `items.tools.agent_toolset_20260401.configs.web_fetch` in the `anthropic_beta_agents` data source has six attributes, all read-only:

- `allowed_domains` (List of String)
- `blocked_domains` (List of String)
- `enabled` (Boolean)
- `max_content_tokens` (Number)
- `permission_policy` (Attributes), the permission policy for tool execution
- `url_sources` (Attributes), which sources contribute URLs the tool may fetch

By comparison, the `glob`, `grep` and `read` configs have only `enabled` and `permission_policy`. The four extra attributes on `web_fetch` are the two domain lists, `max_content_tokens` and `url_sources`.